Every time the agent regenerates a checkout page, a QA engineer opens a browser, resizes the window, takes screenshots and pastes them back by hand. She wants that chore to happen inside the agent's own run. According to Anthropic's article "Building agents with the Claude Agent SDK," an MCP server like Playwright can automate this visual feedback loop. MCP, the Model Context Protocol, provides standardized integrations that an agent can call as tools. With such a server, the agent can take screenshots of rendered HTML, capture different viewport sizes and even test interactive elements, all within its workflow. Capturing several viewport sizes also addresses a limit the article notes, that a single screenshot has limited viewport information. For the QA engineer, the checkout page's renders and interactive checks become steps in the agent's loop.